An auction house generates lot descriptions with Claude, and its engineer has drafted a plan with one line: jump the old Python client two major versions ahead using the same checklist for both hops.

The plan needs splitting. For `anthropic`, the Python SDK for the Claude API, the 0.x to 1.x upgrade ends at 1.x, a line that sends API version `2023-06-01`. Adopting 2.x is handled as an API version migration, since 2.x sends `2026-10-21`, and the 0.x to 1.x steps do not cover it.

So the engineer picks a destination first. If the description generator is headed for 2.x, the work is the API version migration. If the team decides to remain on 1.x, the project follows the 0.x to 1.x upgrade: confirm with `pip index versions anthropic` that a 1.x release is published, then use the newest 1.x listed.